**Why more secondary endpoints lower the odds of showing an effect**

As the number of endpoints in a trial grows, the chance of demonstrating an effect on any secondary endpoint becomes increasingly small once appropriate correction for multiplicity (the testing of many endpoints) is applied. For that reason protocol authors are advised to keep the secondary endpoint list short. The recommendation is made in `FDA-Clinical-Protocol-Template.md`, the NIH/FDA template for Phase 2 and 3 trials found in the anthropics/healthcare clinical-trial-protocol skill.